**We want the same cleanup step applied to about 250 changelog files, and our roster can't take them all at once. Is Managed Agents a poor fit?**

It fits well once dynamic workflows are on. Repeating one step across many items is a typical job for this Claude Managed Agents (beta) feature, along with reviewing hundreds of documents and cross-checking many sources. A roster of subagents is limited by the session's 25 child threads, so it would work in batches. A workflow run, where the server executes an agent-written program of phases in the background, finishes the pieces without batching.

Set `multiagent` to `{"type": "multiagent_20261001", "workflows": {"type": "enabled"}}` and say in the `system` prompt when to start a run. Every agent in the run uses tokens, so the session needs a budget. Amazon Bedrock doesn't support this type.